# Five questions that locate the Compliance API switch for your organization

Answer in order and stop at the first yes.

**1. Has your organization accepted the Enterprise Frontier Safeguards (EFS) and Enterprise Data Controls terms?** Acceptance turns the Compliance API on for it.

**2. Is it a Claude Console organization linked to a parent organization, without EFS?** Claude Console offers you nothing to turn on. A Claude Enterprise tenant has one parent, which centralizes identity, SSO and SCIM, and enablement there flows down to all linked claude.ai and Claude Console organizations. Ask whoever manages the parent, or contact your account team.

**3. Is it a Claude Enterprise organization?** The primary owner uses the claude.ai API settings page. If the parent is enrolled in Centralized Management, a parent organization owner uses `admin.claude.com/api-keys`. Enabling begins activity recording and transcript capture for local sessions, which run on users' machines.

**4. Does it run on Claude Platform on AWS or Claude Models on Google Cloud (Anthropic managed)?** Use the **Compliance API** toggle at `platform.claude.com/data-controls/compliance`. AWS requires the Admin role and the `UpdateComplianceSettings` IAM action on `Resource: "*"`. Google Cloud requires the `roles/claude.admin` IAM role and opening the Console from the Google Cloud console.

**5. Is it a standalone Claude Console organization?** An organization admin uses that same toggle, and the effect is immediate. Self-service is open to Claude Enterprise organizations and to standalone Console organizations that are eligible. On the Claude API, if you are an admin, have no parent organization, and still meet a page-not-found error or no **Compliance API** section, you might not be eligible. Contact your account team or Anthropic support.